**Q: I always assumed `disableAutoUpdates` was purely about app updates in Claude Desktop. A teammate says it affects Cowork as well. Who's right?**

Your teammate is right. Claude Desktop v2.26454.0, released on 2026-10-06, gave the managed key `disableAutoUpdates` a second job: it also decided when Cowork's workspace is downloaded. With that release the workspace downloaded in the background instead of at the first task, unless `disableAutoUpdates` was `true`.

On v2.26454.0 or later, then, a device with the key set to `true` gets no background download and fetches the workspace at the first Cowork task. A device where the key is not `true` fetches it in the background.